After a workshop, a product manager wants her assistant to create a written document in Zoom and fetch it again later. She looks at the tools of the main Zoom MCP server in the Zoom plugin for Claude and finds only meeting search, meeting assets and recordings.

Documents live elsewhere. The plugin exposes Zoom Docs through a second bundled server named `zoom-docs-mcp`, hosted at `mcp.zoom.us`, whereas the main server is at `mcp-us.zoom.us`. The Docs server is purpose-built for creating and retrieving Zoom Docs. For that reason the plugin's `zoom-mcp` skill sends Docs-specific MCP work to `zoom-docs-mcp` instead of the main server. The tools documented on Zoom's official Docs MCP page are `create_file_with_content` and `get_file_content`, which match her two needs.